A support ticket router defines three tools: send to billing, send to technical support and send to sales. Every ticket must go to a single queue. The developer currently retries whenever Claude replies in prose or picks two queues.

The Claude API can require exactly one tool call. When the `tool_choice` type is `any` or `tool`, setting `disable_parallel_tool_use` to `true` means Claude calls one tool, no more and no fewer:

```json
{"type": "any", "disable_parallel_tool_use": true}
```

The type matters here. With `auto`, the same flag only sets a maximum of one, and a plain text answer stays possible.

Types `any` and `tool` need a model with forced tool use, such as Claude Opus 5. Models lacking it respond to those types with a 400 error.